The trainer who onboards new accountants to Claude Desktop has two requests for IT. Announcements of new features distract people mid-lesson, so she wants them hidden. Her colleague, who wires up many tools, wants Claude to be able to search them.

Claude Desktop v1.21459.0 (2026-07-14) added a boolean managed configuration key for each request. `disableFeatureDiscovery` hides feature announcements, and `toolSearchEnabled` enables tool search. An administrator using device management (plist or registry) sets both MDM keys to `true`.

The JSON form, used for a local file or bootstrap remote configuration, puts them in different objects. The first becomes `disabled` under `featureDiscovery`, and the second keeps its name under `workspace`:

```json
{
  "featureDiscovery": {
    "disabled": true
  },
  "workspace": {
    "toolSearchEnabled": true
  }
}
```